An operations engineer, Greta, runs a nightly script that calls Claude Code non-interactively with `claude -p`. Wanting to follow up on one run, she got `No conversation found with session ID`, then opened the `claude --resume` session picker and scrolled through it without finding the run.

The picker won't show it. Sessions created with `claude -p` or the Agent SDK don't appear in that list, even when `Ctrl+A` widens it to every project on the machine. Greta has to compare the ID she typed with the `session_id` that the original run printed. For a non-interactive run, that value is the `session_id` field in the output produced by `--output-format json`. With the exact value, she resumes on the machine where the script ran:

```bash
claude --resume <session-id>
```